**Where a Claude Desktop extension declares its purpose, tools and settings**

A local MCP server packaged for Claude Desktop has to state its purpose, the way it is launched, the tools it offers, and the configuration it depends on. Developers record all of this in one metadata file, which travels with the server inside the MCP Bundle (MCPB), a zip archive with the `.mcpb` extension. That file is `manifest.json`, and it is mandatory for every bundle.